**Filling the gap after a company login lapses**

Claims adjusters at a crop-insurance office log in with their company account and watch an agent assemble field reports. On long jobs the feed freezes, so users rerun the task, not knowing that the first run never stopped.

The cause is token expiry. In self-hosted Claude Managed Agents releases after 0.17.0, the server began closing a client's event stream 1 minute after its single sign-on token expires. The agent's turn carries on, and the client receives no error to explain the closure.

Rerunning is unnecessary. When the stream closes, the app should obtain a fresh token from single sign-on, reconnect with it, and list the session's past events to recover whatever happened while it was disconnected. Any deployment upgrading from 0.17.0 or earlier needs this handling in its clients.